A `reason_code` accompanies `ask` and `deny` outcomes in the `evaluation` object of a Claude Managed Agents tool-use event under the `auto` policy. It has two uses: your client can branch on it, and it can be kept in audit records. It is not text to show end users. Write the branching code so that it tolerates a `reason_code` it doesn't recognize, and give an unfamiliar `evaluation.type` the same treatment.